Delegation can be decided at runtime instead of being fixed ahead of time in an agent's design. One measured example involves an inventory agent whose hardcoded subagents (separate agents, each with its own context window and goal) numbered 3 before decomposition and 0 afterward. That result appears in the before-and-after table of the StockPilot workshop, published in the anthropics/cwc-workshops repository.